**Q: I thought any setting could be locked at any group level in Claude for Government. Why can't I lock most things for a group inside my organization?**

Locking is limited at that level. An organization group setting applies to people who belong to both a directory group and your organization, and only three lists can be locked there:

- **Allowed connectors**
- **Approved plugin sources**
- **Blocked plugin sources**

To lock one, choose the group in the scope bar on the Config page, expand the list, choose **Must use this value** and save. The lock reaches the people that group's settings apply to. A member who also belongs to a higher-priority group with any configuration gets that group's settings instead, and the lock doesn't apply to them.